**Do I have to resend the same PDF to my agent in every session?**

*New to self-hosted Claude Managed Agents here. My agent needs the same product manual in lots of conversations, and sending it each time feels wasteful.*

No. The Files API on a self-hosted Claude Managed Agents server is built for this case: a client uploads an image or a document once, then shows it to an agent in any message by the file's ID.

It fits three needs:

* You have images or documents that an agent should read.
* You want an agent to work on files in its sandbox and hand back the results.
* You want to reuse a file across messages or sessions without uploading it again.

Your manual matches the first and third. Keep in mind that on self-hosted servers the feature is in preview and stays off until you provide a file store.